The purchase order (PO) number and invoice recipients for a Claude Enterprise plan are edited in Organization settings > Billing. Editing requires being an Owner or Primary Owner, or holding a custom role with the Billing permission set to "Can manage". A change affects only invoices issued after it is made. Someone who sees these details as read-only should ask an owner or the Anthropic account manager to update them. Plans billed through AWS Marketplace lack both settings.